After claiming the API credits from his Claude Ultra plan, a developer building a parking-permit renewal assistant decides to refactor it with Claude Code, using the same Claude Console organization. The assistant's Claude API calls succeed, but Claude Code shows:

```text
Credit balance too low · Add funds: https://platform.claude.com/spending/billing
```

Claude Code displays this when an organization holds only the credits included with a Max, Ultra, or Team plan and sends a request that they don't cover. A Claude Code session is such a request. The included credits pay for the Claude API, Claude Managed Agents, the Claude Agent SDK and the playground in the Console, and they exclude Claude Code. The message can therefore appear while included credits remain unspent. The link in it leads to the Console's Billing page, where credits are purchased.